`input_transformations` entries on Claude API responses report thinking blocks dropped by the preserved-thinking check when `drop_block` is set. That check verifies that the system prompt, tools and earlier messages still match what produced each block. Counted per request, these entries exaggerate the damage. Take a conversation of ten turns whose harness (the application code that builds requests) makes one edit at turn 3: eight responses carry entries, yet the conversation has a single break.